A print shop's C# quoting tool already asks Claude for a typed answer with `client.Messages.Create<ContactInfo>(...)`, yet the developer still plans to grab the first content block's text and deserialize it by hand. That work is already done. With structured outputs, which hold Claude's reply to a JSON schema, the Claude C# SDK parses each text block back into `T` after a `Create<T>()` call, and `block.Parsed()` exposes the value.

```csharp
if (response.Content.Select(block => block.Parsed()).OfType<ContactInfo>().FirstOrDefault() is { } contact)
{
    Console.WriteLine(contact);
}
```

The expression calls `Parsed()` on every block, keeps only values of type `ContactInfo`, and takes the first one. The `is { } contact` pattern binds the result only when one exists, so the body is skipped otherwise. With a record type, the printed line looks like `ContactInfo { Name = John Smith, Email = john@example.com, PlanInterest = Enterprise, DemoRequested = True }`.